Once a consensus rule has been used to pick which binder designs make the final set, it stops serving as an independent check on them and becomes part of the objective for that set. A dossier on de novo miniprotein binders should say so whenever selection relied on such a rule. This condition and its wording are given to Claude by the honest-limits reference file of binder-gauntlet, a skill in Anthropic's life-sciences GitHub repository.